An administrator who wants uploads screened without passing their bytes or text in the file check can leave **Send file content** at its default, off. The file frames that Anthropic then sends to the organization's AI security server, one per covered upload, hold no content from the file. The server can still allow or deny each file, working purely from its Microsoft Purview sensitivity labels, also called MIP labels. This label-only approach is part of the beta file checks in Inference hooks for Claude Enterprise organizations.